Syncing chats between phone and laptop means that a budgeting app needs its own key on every message, and its TypeScript has long added one by extending the SDK's message interface. That declaration fails under `@anthropic-ai/sdk` v1, which targets Claude API version `2026-10-21`. `Anthropic.MessageParam` is now the union `UserMessageParam | AssistantMessageParam | SystemMessageParam`, and an interface can't extend a union, nor can a class implement one.

A type alias with an intersection keeps all three roles and adds the field:

```typescript
// Before v1
interface StoredMessage extends Anthropic.MessageParam {
  id: string;
}

// v1
type StoredMessage = Anthropic.MessageParam & { id: string };
```

Where the app stores only one role, such as a queue of unsent questions, it can keep an interface or class and name that role's type, `UserMessageParam`, instead of the union.